Nine tools make up the set published by a business finance plugin on the Claude marketplace. Four names begin with "get": `get_fdql_syntax`, `get_dataset_schema`, `get_distinct_values` and `get_sample_rows`. Two begin with "list," namely `list_datasets` and `list_my_companies`, and two with "open," namely `open_transactions_requiring_input` and `open_integration_connection`. The remaining one is `execute_query`. All nine appear under the Tools heading of the Finaloop listing.